Part 1 of the ip-legal plugin's cold-start interview, in Anthropic's claude-for-legal repository, lists the practice areas a user can pick. Trademark covers clearance, prosecution, enforcement and brand watch. Patent covers FTO (freedom to operate), infringement triage and portfolio maintenance. Copyright covers registration, DMCA, licensing and fair use triage. Trade secret covers classification, misappropriation response and policy. Open source covers license compliance, copyleft obligations and outbound OSS. "All of the above" is also offered. The plugin does not do patent claim drafting.